On Claude Sonnet 5.5, Claude Haiku 5.5, Claude Fable 5.2, and Claude Mythos 5.2, encrypted reasoning, returned as thinking blocks, is dropped without an error when it comes from an account that isn't linked to the one making the request. The cost shows up as a slower, more token-heavy next response. Developers meet the same slowdown and extra token use outside their own API code when they switch accounts partway through a Claude Code session.